Update RBAC Group is an endpoint in the beta organization part of the Claude API, called as `POST /v1/organizations/rbac_groups/{rbac_group_id}`. Its job is to change the name of an existing RBAC Group, which is identified by the ID in the path. Two limits apply. Only Claude Enterprise organizations can use it, and it cannot modify a group that an identity provider provisioned, meaning a group whose source type is `"scim"`.

```
POST /v1/organizations/rbac_groups/{rbac_group_id}
```